The close reason `responded` on a Safety Case in Enterprise Frontier Safeguards (beta) confirms that Anthropic has received your response. Anthropic closes a case once it reads a valid response. With the Safety Cases API, that happens at once. With a response file, a case that is still open a day after you wrote the file calls for troubleshooting. Should Anthropic need more information about your response, it sends a Safety Notice or your Anthropic account team gets in touch.